**How often should we revisit our Claude Code hooks and skills?**

Anthropic's article "How Claude Code works in large codebases" tells teams to expect a meaningful configuration review every three to six months. It says a review is also worthwhile whenever performance feels like it has plateaued after major model releases. The reason is that skills (packaged task instructions) and hooks (event-triggered scripts) built to compensate for a specific limitation, in the model's reasoning or in Claude Code's own tooling, become overhead once that limitation is gone. Anthropic's example is a hook that intercepted file writes to enforce `p4 edit` in a Perforce codebase. It became redundant once Claude Code added native Perforce mode.